**The customer approved our connection and I have a token from `auth.claude.com`. Do the billed Claude requests go to that same server?**

They go to a different host. In Claude Platform OAuth (beta), `auth.claude.com` serves the OAuth endpoints: the approval page, the pushed authorization request (PAR) endpoint, the token endpoint and the revocation endpoint. Requests that bill a customer are Claude API requests, so you send them to `https://api.anthropic.com`.

User profile requests belong on `https://api.anthropic.com` too. If your configuration has one base URL for the integration, split it in two: one for OAuth calls at `https://auth.claude.com`, and one for the Claude API.